# Anatomy of an EKS projected token for the Claude API

A pod on Amazon EKS can authenticate to the Claude API through Workload Identity Federation (WIF), in which the workload trades a signed OIDC identity token for an Anthropic access token. On EKS, that identity token can be a JSON Web Token (JWT) that Kubernetes projects into the pod. Decoded, one looks like this:

```json
{
  "iss": "https://oidc.eks.us-west-2.amazonaws.com/id/6FA42E7BFDE8549CB...",
  "sub": "system:serviceaccount:inference:inference-worker",
  "aud": ["https://api.anthropic.com"],
  "kubernetes.io": {
    "namespace": "inference",
    "serviceaccount": { "name": "inference-worker", "uid": "..." }
  },
  "exp": 1775524120,
  "iat": 1775523520,
  "jti": "..."
}
```

**`iss`** names the signer, which is the cluster's own OIDC issuer. No two clusters share one. This URL is what gets registered with Anthropic as the federation issuer, and the AWS CLI prints it:

```bash
aws eks describe-cluster \
  --name <cluster-name> \
  --query "cluster.identity.oidc.issuer" \
  --output text
```

**`sub`** is built from the pattern `system:serviceaccount:<namespace>:<service-account-name>`. Here the namespace is `inference` and the service account is `inference-worker`. The `kubernetes.io` object repeats both names and adds the service account's `uid`.

**`aud`** is an array. Its value comes from the `audience` field of the `serviceAccountToken` projection in the Pod spec, and for the Claude API that value is `https://api.anthropic.com`. The same audience string is used by workloads that obtain their token from AWS STS `GetWebIdentityToken`, where it is passed as an argument of the call.

**`exp`, `iat` and `jti`** complete the claim set.

A decoded token whose `aud` is `sts.amazonaws.com` came from a different file. IAM roles for service accounts (IRSA) injects that token at the path in `AWS_WEB_IDENTITY_TOKEN_FILE`, and it serves AWS role assumption and AWS API calls. The Claude API exchange needs a separately projected token, mounted at a path of its own.